# How to let Claude read long command output inline in Claude Code

When Claude Code runs a Bash or PowerShell command that succeeds, Claude receives up to 30,000 characters of the output inline by default. Longer output is written to a file, and Claude is given a short preview together with the path of that file. The `bashOutputMaxChars` setting moves this limit.

**1. Check your version.** The key requires Claude Code v2.1.261 or later.

**2. Decide whether you need it.** A higher limit helps when output regularly exceeds the default, as a verbose build or a complete test-suite log can, and you want Claude to see that output without opening the saved file.

**3. Pick a settings file.** Any of the four works: `~/.claude/settings.json` (user), `.claude/settings.json` (project), `.claude/settings.local.json` (local) or managed settings deployed by an organization.

**4. Add the key with a character count.**

```json
{
  "bashOutputMaxChars": 100000
}
```

With this value, a successful test run that prints 80,000 characters reaches Claude inline, while a run that prints 110,000 characters is saved to a file and arrives as a preview plus a path.

**5. Stay within the supported range.** The value must be a positive integer, and Claude Code clamps it to between `4000` and `128000`. A value of `500000` therefore acts as `128000`, and a value of `1000` acts as `4000`.

**6. Account for the environment variable.** Once `bashOutputMaxChars` is set, Claude Code ignores `BASH_MAX_OUTPUT_LENGTH`. If that variable is exported in your shell, changing it no longer affects the limit while the key is present, so adjust the key instead.